**Q: Our `autoModeRules` work inside Claude Desktop on 3P, but people also type `claude` in a terminal. Don't the same rules cover that automatically?**

They don't. A `claude` command that runs in a terminal or in a session's shell doesn't get `autoModeRules`, the Claude Desktop key that tunes the Auto mode safety classifier.

To cover that command, deploy Claude Code's `autoMode` settings in Claude Code managed settings on each device. `autoModeRules` takes the value of those same `autoMode` settings, so the lists have the same form in both places.

You can use the two together. A session that gets both `autoModeRules` and the managed `autoMode` settings combines the lists.